**Q: Can Civic IQ tell me who to talk to at an agency? I'm guessing the free plan caps that.**

Your guess is correct on both counts. Civic IQ, a Claude marketplace listing that offers sales intelligence for selling to US state and local government, can look up decision-maker contacts at a government agency, by name and job title. You ask in plain language from inside Claude, and Civic IQ searches its government data. The free plan does include contact lookups, but the listing describes them as "limited contact lookups." That plan requires a Civic IQ account and no credit card, and it also includes RFP search and signal search.